# Useful Notes and Wasted Lines in CLAUDE.md: Two Comparisons

The update guidelines of the claude-md-improver skill, part of Anthropic's CLAUDE.md Management plugin, accept some notes for a project's CLAUDE.md memory file and reject others that look similar.

## A gotcha compared with a one-off fix

Both of these notes concern a problem in the project. The guidelines accept a gotcha, meaning a non-obvious trap, because writing it down prevents a debugging session from being repeated:

```markdown
- Tests must run sequentially (`--runInBand`) due to shared DB state
```

A record of a single past repair is rejected, on the grounds that the problem won't recur and the note clutters the file:

```markdown
We fixed a bug in commit abc123 where the login button didn't work.
```

## A package relationship compared with obvious code information

Both of these notes describe the structure of the code. The first is accepted as architecture knowledge that isn't obvious from the code:

```markdown
The `auth` module depends on `crypto` being initialized first.
Import order matters in `src/bootstrap.ts`.
```

The second is rejected because the class name already says the same thing:

```markdown
The `UserService` class handles user operations.
```

## Advice that fits every project

Generic best practices are also excluded. Lines such as "Always write tests for new features." and "Use meaningful variable names." are universal advice, and the guidelines leave them out because they are not specific to the project.